# A stuck session in Claude Tag

A stuck session in Claude Tag is one that has neither replied nor posted an error. It shows up in a single Slack thread: a working indicator appeared under a request, no reply followed, Claude still answers normally in other channels and threads, and the thread contains no mute notice and no stop notice. Since the problem is confined to that one session, workspace-level fixes don't apply.